`budget_tokens` marks the manual thinking mode of earlier Claude models, known as extended thinking, and Claude Opus 4.5 is one of the models that use it. Claude Opus 4.5 also has the effort parameter, which defaults to `high` on the Claude API. The current models (Claude Fable 5.2, Claude Opus 5.6, Claude Sonnet 5.6 and Claude Haiku 5.5) use adaptive thinking instead: the model itself decides how much to think, and effort steers that decision.